"The founder's playbook: Building an AI-native startup" from Anthropic sets two startup models side by side. The traditional one assumed a company needed engineers to build, salespeople to sell and ops people to run the business, and it treated headcount as a sign of organizational momentum and product maturity. Early-stage startups in 2026 are described as extremely lean by design, often the founder alone or with a few others. By centering technical and organizational development on AI as infrastructure, the playbook says, they can reach product validation, early revenue or even profitability before scaling the team.